**We have a few shared Macs in the office. We deployed the recent Claude Desktop PKG, yet people still get asked for an admin password at update time. Why only on these machines?**

Shared Macs behave differently, even with the `.pkg` of Claude Desktop 7.37095.0 or later in a third-party (3P) deployment. After an update installs for one standard user, macOS asks the Mac's other standard users for an administrator's name and password before the next update installs. After an update installs for an administrator, or after an administrator enters their name and password at that prompt, macOS asks every standard user.

To avoid the prompt on such a Mac, stop automatic updates by setting `disableAutoUpdates` to `true`, and deploy each version yourself.